**Recognizing the `svac_` identifier**

An identifier such as `svac_01SDCCSbTxrXDpWc1phhtcfK`, starting with `svac_`, is the `id` of the sample service account in Anthropic's Claude API reference. That account is called `ci-deploy-bot` and holds the `admin` organization role. It appears in the example response of List Service Accounts, `GET /v1/organizations/service_accounts`, which is called with an `org:admin`-scoped OAuth access token rather than an Admin API key. Four of its fields look like this:

```json
{
  "type": "service_account",
  "id": "svac_01SDCCSbTxrXDpWc1phhtcfK",
  "organization_role": "admin",
  "name": "ci-deploy-bot"
}
```